**Several of us will be running `terraform apply` on the Claude Gateway module for Cloud Run. I figure we should keep state somewhere remote instead of in the repo. Right?**

Yes. The module's README recommends a remote state backend for teams so that state is shared, locked and kept out of git. It also warns that state holds secrets and should never be committed. The example it gives is a `backend.tf` file using the `gcs` backend:

```hcl
# backend.tf
terraform {
  backend "gcs" {
    bucket = "<your-tf-state-bucket>"
    prefix = "claude-gateway/cloudrun"
  }
}
```

Replace `<your-tf-state-bucket>` with the name of your own state bucket. The example prefix is `claude-gateway/cloudrun`.